**Comparison: the two components of the Screen Browser plugin**

The Claude marketplace on claude.com lists a plugin called Screen Browser, presented as a way to record demo, tutorial and promo videos of a web app with AI voiceover. The plugin includes two components whose names are easy to confuse, because only the first letter's case separates them.

| | Screenbrowser | screenbrowser |
|---|---|---|
| Spelling | Capital S | All lowercase |
| Role | Connector | Component for recording videos of a web app |
| What the listing says | "Connects to mcp.screenbrowser.com" | "Record a video of a web app with Screen Browser" |

The entry for the Screenbrowser connector is brief. It gives the address that the connector reaches, mcp.screenbrowser.com.

More detail accompanies the lowercase screenbrowser component. Its description names the kinds of video it is meant for:

- a demo
- a tutorial
- a walkthrough
- a promo
- an onboarding video
- a launch video
- a video for a pitch deck

That list is longer than the one in the plugin's headline summary, which mentions only demo, tutorial and promo videos. Walkthroughs, onboarding videos, launch videos and pitch deck videos are added in the component's description.

The same description also states when screenbrowser applies. It says to use the component when someone asks for a video of their app, with wording such as "make a video of my app".